**scan-plugins: authentication**

scan-plugins, the Claude-based plugin scanning action in anthropics/claude-plugins-community, is bot-free and needs nothing except Anthropic API auth. Two routes exist. One is an `ANTHROPIC_API_KEY` secret. The other is Workload Identity Federation, configured through inputs such as `anthropic-federation-rule-id`, which exchanges the calling job's GitHub OIDC token for a short-lived access token, so no static key is involved. When neither is configured, the AI review skips gracefully. That lets an organization add the workflow everywhere first and roll auth out incrementally.

```yaml
with:
  anthropic-federation-rule-id: fdrl_...
  anthropic-organization-id: <org-uuid>
  anthropic-service-account-id: svac_...
```